`company-profile.md` is a company profile shared by the plugins in Anthropic's claude-for-legal repository, stored at `~/.claude/plugins/config/claude-for-legal/company-profile.md`. The corporate-legal plugin's cold-start-interview skill tells Claude to look for it. If it exists, Claude shows a one-line confirmation and skips the company questions once the user confirms. If it is missing, Claude asks those questions and writes the answers there, following `references/company-profile-template.md` in the plugin root, so that the other legal plugins can skip them.